# Route A and Route B of the Binder Gauntlet guide compared

Anthropic's anthropics/life-sciences repository includes the binder-gauntlet skill, whose guide gives two routes for running a miniprotein binder design session in Claude Code. They share one design brief (the prompt that requests the panel) and differ in where the GPU work happens.

| | Route A | Route B |
|---|---|---|
| GPU work | A GPU machine the user controls | Batch jobs on the user's cluster |
| Order | Done first | Only after Route A has been completed once |
| Where Claude Code runs | On the GPU machine | Where `kubectl` has a context for the cluster, or on a login node with `sbatch` |
| Brief | Pasted as written on a first run | The Route A brief unchanged, plus one added instruction |
| Session time | About an hour on one local GPU | Nearer two hours |

Route B has a further prerequisite: the image or environment that `cluster/README.md` describes must already be in place. The brief needs no rewriting for a cluster because `TOOLS.md`, the page stating how each tool is called, already says where the GPU work goes. The one addition is "follow the rules in binder-gauntlet/cluster/README.md". The longer duration comes from each step waiting to schedule.

For Route A, the guide describes what follows the brief: Claude reads `TOOLS.md` and the structures, names its binding site within a few minutes, screens the controls and launches the first generator batches, with no need for the user to watch unless a question comes up.

Both routes leave a `jobs/` folder containing each script Claude wrote for a GPU step and its log. A Kubernetes run adds the manifest that was applied. The guide treats these files and the session transcript as the record of what ran, to be kept with the outputs.